**Threshold compaction on Amazon Bedrock**

*We call Claude through Amazon Bedrock (not bedrock-runtime). Can I assume compaction covers the same models as the Claude API, including Opus 5.6?*

No, the Amazon Bedrock list is narrower. Threshold compaction, the feature that summarizes older context once input tokens reach a trigger, is listed there only for the Messages API, in beta, with:

- Claude Fable 5.1 and 5
- Claude Mythos 5.1 and 5
- Claude Opus 5.5, 5, 4.8 and 4.7
- Claude Sonnet 5.5 and 5
- Claude Haiku 5.5

Claude Opus 5.6 isn't among them, and neither are Claude Opus 4.6, Claude Sonnet 5.6 or Claude Sonnet 4.6. Managed Agents has no compaction listing on Amazon Bedrock. The separate Amazon Bedrock (bedrock-runtime) offering has its own model list, which does include Claude Opus 5.6.